**Decision guide: which refusal fallback mechanism fits a PHP application?**

An application built on the Anthropic PHP SDK has three ways to move a refused Claude Fable 5.2 request (one whose `stopReason` is `'refusal'`) to a fallback model. The provider and the client class decide which one applies.

**The provider supports server-side fallbacks.** Use the beta `fallbacks` parameter, which new `claude-fable-5-2` code should include by default. Pass `fallbacks: [['model' => 'claude-opus-4-8']], betas: ['server-side-fallback-2026-07-01']` to `$client->beta->messages->create()`.

**The provider has no server-side support, and the client has `->beta`.** Let the SDK do the retrying. Its `RefusalFallbackMiddleware` repeats refused `->beta->messages` calls on the fallback model from the client side. Install it by giving the client this option:

```php
requestOptions: ['middleware' => [new RefusalFallbackMiddleware([['model' => 'claude-opus-4-8']])]]
```

Write the model with the ID that your provider uses for it. Each conversation also needs one `new BetaFallbackState()`, passed as `requestOptions: ['fallbackState' => $state]`.

**The client is `MantleClient` (Amazon Bedrock) or `Foundry\Client` (Microsoft Foundry).** Write the retry yourself. The middleware acts on `->beta->messages` calls, and through at least SDK version 1.22.0 neither of these two clients has a `->beta` property, so the middleware has nothing to act on. Note also that Claude Fable 5.2 is not available on `MantleClient`, so a hand-written retry there concerns other models.